A translation service for trade contracts runs on Claude Platform on AWS, where AWS IAM controls access to the Claude API. Its developer wants one workspace to keep answering live requests, but nobody should be able to queue bulk jobs or upload documents there.

An IAM Deny statement scoped to that workspace's ARN fits this goal. Two actions go in the list: `aws-external-anthropic:CreateBatchInference`, which authorizes `POST /v1/messages/batches`, and `aws-external-anthropic:CreateFile`, which authorizes `POST /v1/files`. The `Resource` is the workspace ARN, in the form `arn:aws:aws-external-anthropic:{region}:{account-id}:workspace/{workspace-id}`.

Live requests survive because synchronous inference uses a separate action. `CreateInference` authorizes `POST /v1/messages`, and the Deny statement does not name it. With an Allow policy such as `AnthropicInferenceAccess` attached as well, the translation service keeps calling `POST /v1/messages`, while batch creation and file upload are blocked on that workspace.